A technical reviewer at an electronics reseller asks exactly which actions a back-office assistant can take without stopping to ask, and whether it gets the CLI's general built-in tools.

For `merchant_agent_sdk` in Anthropic's anthropics/commerce-agents repository, the answer is a fixed list. `merchant_tools.py` registers every tool contract in `merchant_agent.tools.registry` except `load_skill` and `run_analysis`, descriptions and schemas included, and runs each call through `MerchantToolExecutor`. The options allow-list those tool names under `permission_mode="dontAsk"`. The only built-in tool mounted is `Skill`, which loads skills, with one addition: `Task`, the transport for delegating work, is mounted when analysis is enabled. The reviewer can therefore read the registry to see the agent's tool surface.